The browser use tool on Claude Platform is eligible for zero data retention (ZDR), and restrictions apply to Covered Models. The tool lets Claude navigate and interact with webpages in a browser your application runs. Screenshots, page text, and tab state that you return to Claude are part of your API request content, and they follow your ZDR arrangement if you have one, or the standard retention policy otherwise.